Since Tuesday, the monthly reports that a finance team produces with a shared Claude skill have come out in a different layout. The team lead suspects that someone swapped in new skill content and asks the IT administrator to find out when.

The administrator queries the Compliance API activity feed for `claude_skill_replaced`, the activity recorded when a skill is replaced:

```
GET /v1/compliance/activities?activity_types[]=claude_skill_replaced&activity_types[]=claude_plugin_version_created
```

In a `claude_skill_replaced` record, `actor` and `created_at` show who acted and when. The `skill_version` field, optional and nullable, holds the version of the skill after the replacement, not the one that was there before.

The second filter value covers the exception. If the skill works as a plugin, no `claude_skill_replaced` activity is recorded, and `claude_plugin_version_created` is recorded instead.